The pair `ant profile set workspace_id` followed by `ant auth login` retargets an existing profile of the Claude Platform `ant` CLI at another workspace. Step one stores the new `wrkspc_...` ID on the profile, which is a named sign-in. Step two cannot be skipped, since the token already held remains scoped to the previous workspace. Naming the profile in the sign-in also makes it the active profile.

```bash
ant profile set workspace_id wrkspc_01... --profile other-ws
ant auth login --profile other-ws
```